**When a request needs a capability that the client never declared**

A Model Context Protocol (MCP) server sometimes receives a request that it can process only with an optional client feature. If the client did not declare that feature, assuming support is forbidden. The server has to answer with a JSON-RPC error that names what is missing, and an HTTP server pairs it with status `400 Bad Request`. SEP-2575 ("Make MCP Stateless", Final, created 2025-06-18) ties this check to the request's own `clientCapabilities`. Post-finalization changes are tracked in the current specification rather than the SEP.